**Cookbook recipe: a terminal greeting that types itself out (Anthropic Python SDK)**

*Result.* Claude's answer appears on screen piece by piece while the Messages API is still producing it.

*Ingredients.* You need an `anthropic.Anthropic()` client, a model that supports streaming, and a `with` block to hold the stream open.

```python
client = anthropic.Anthropic()

with client.messages.stream(
    max_tokens=1024,
    messages=[{"role": "user", "content": "Hello"}],
    model="claude-opus-5-6",
) as stream:
    for text in stream.text_stream:
        print(text, end="", flush=True)
```

*What happens underneath.* At the API level, incremental delivery is requested with `"stream": true`, and the reply travels as server-sent events (SSE). Each event pairs a name line, for example `event: message_stop`, with JSON data whose `type` repeats that name. Looping over `stream.text_stream` hands your code only the text.

*Variations.*

- If nobody reads the output until it is finished, drop the loop and call `stream.get_final_message()` inside the block. The SDK still streams internally and returns one complete `Message`.
- An asynchronous program can stream as well, since the Python SDK allows both sync and async streams.
- Python and TypeScript each give you several ways to stream. The PHP SDK does it through `createStream()`.

*Substitutions.* A project that stays on a 4-series model can change the `model` string. Streaming is supported on `claude-opus-4-8`, `claude-opus-4-7`, `claude-opus-4-6`, `claude-opus-4-5-20251101`, `claude-sonnet-4-6` and `claude-haiku-4-5-20251001`. Two of those IDs end in a date, and the date is part of the ID.